A backpack designer argues that a similarly named tent company is no concern because the two sell different products. The `/ip-legal:clearance` trademark skill in Anthropic's claude-for-legal repository frames the question differently. According to the skill, similarity of goods or services does not ask whether the goods are identical; it asks whether consumers would expect them to come from the same source. The earlier name's strength matters too. The skill has Claude rate the prior mark as fanciful, arbitrary, suggestive, descriptive or generic, and note any evidence of fame, because a strong prior mark gets wider protection. For both factors, Claude is told to raise a flag that states what cuts each way and where the uncertainty is. Whether confusion is likely is left to the attorney.